`/performance-report`, part of the Marketing plugin for Claude, builds a marketing performance report. The report contains key metrics, trend analysis, wins and misses, and optimization recommendations that are prioritized. The command is meant for occasions such as wrapping up a campaign, and also for preparing recurring reports on a weekly or monthly schedule.